**Pruning screenshots while breakpoints keep hitting**

Cache breakpoints continue to hit as long as a computer use agent's message array does not change between prunes. To get that stability, Anthropic's tested approach waits until the number of screenshots passes `keep_n + interval`, where `keep_n` is how many recent screenshots stay at full resolution and `interval` is the batch size. It then turns the oldest `interval` screenshots into placeholders all at once. "Best practices for computer and browser use with Claude" (May 13, 2026) presents this as the cache-aware rolling buffer.